**Allowed egress hosts**

**Allowed egress hosts** is a list on the Enterprise Admin Console's **Capabilities** page under **Desktop 3P**. On macOS, Linux, and WSL2, it makes Claude Code in the terminal run Bash commands in the sandbox. Sandboxed commands can reach the listed hosts, the organization's OpenTelemetry endpoint, and `api.anthropic.com` unless **Block nonessential telemetry** is on. The limit has gaps: a developer can exclude a command from the sandbox in their own settings, and on native Windows, or wherever the sandbox can't start, the list doesn't limit Bash commands.